**Q: In Claude Code hooks, if my `PostToolUse` hook rejects something, there's no way to tell Claude why and let it carry on, right? I'm also tired of quoting paths in hook commands.**

A: There is a way. Claude Code 2.1.139 added `continueOnBlock`, a config option for `PostToolUse` hooks. Set it to `true` and the hook's rejection reason is fed back to Claude, and the turn continues.

The quoting problem got a fix in the same release. Hooks gained an `args: string[]` field, known as exec form. With `args`, Claude Code spawns the command directly, without a shell, so path placeholders never need quoting.